**`vault_ids` in Python's `client.beta.sessions.create`**

`vault_ids` names the vaults whose credentials a Claude Managed Agents (beta) session uses to authenticate MCP servers. It is an argument of session creation, so the credentials are attached once and reach every thread, meaning each agent's separate event stream and conversation history.

```python
session = client.beta.sessions.create(
    agent=lead_agent.id,
    environment_id=environment.id,
    vault_ids=[vault.id],
)
```

The vaults need a credential for each MCP server that any agent in the session uses. That includes a server declared only by a subagent and never by the lead agent.